A freelance paid-media consultant has just taken over a client's LinkedIn advertising and wants a broad first assessment before forming opinions. The client sells to other businesses and cares about qualified pipeline. The skill that fits is `linkedin-ads-audit`, one of 12 read-only skills in the LinkedIn Ads Optimizer – Automations.app plugin for Claude. Automations.app describes it as auditing LinkedIn Advertising in Campaign Manager for B2B campaigns, lead generation, targeting, creative, conversion measurement and qualified pipeline. Those six areas run from the campaigns themselves through to the result the client cares about, which suits a first pass over an unfamiliar account. The plugin makes no account writes, uploads or spend, so the audit leaves the client's campaigns as the consultant found them.